**Are task budgets generally available yet? I'd like to drop the `betas` argument from my Python call.**

Keep it. Task budgets, which give Claude an advisory token allowance for an agentic loop, are in beta. You use them through the Messages API with a supported model, such as Claude Opus 5.6, and the `task-budgets-2026-03-13` beta header is required. Supported models vary by platform.

```python
client = anthropic.Anthropic()

with client.beta.messages.stream(
    model="claude-opus-5-6",
    max_tokens=128000,
    output_config={"task_budget": {"type": "tokens", "total": 40000}},
    messages=[{"role": "user", "content": "Summarize the open issues."}],
    betas=["task-budgets-2026-03-13"],
) as stream:
    response = stream.get_final_message()
```